Chloe, IT manager at a hotel group, planned to flip every employee's Google address to the new company domain on Friday night and check Claude on Monday. She has already verified both domains in Claude and set Google to keep sending the old addresses through a custom attribute.

An email domain change under Claude's Google Workspace single sign-on (SSO), without Google directory sync (SCIM), is done in stages. Chloe first changes the primary email for two or three test users, has them sign in with SSO, and confirms that their chats are there. Next she turns on Require SSO for both the old and the new domain. Without Require SSO, users who sign in another way with their new address land in a new, empty account. Only then does she change the primary email for everyone else, keeping their old addresses as aliases.